Managing production deployments of Claude at scale calls for governance controls, observability controls and cost controls. Developers and architects who want to learn how to apply all three when moving an agent into production on Azure can watch an on-demand webinar on claude.com that lists this among its learning goals: "Claude in Microsoft Foundry: Building agents for production".